A product marketer at Anthropic has finished a launch blog post and would like to catch legal problems himself before a lawyer sees it.

Anthropic's legal team built the Marketing Material Self-Review Tool for this step. It lets go-to-market employees check their own content before sending it to Legal for final review. The marketer pastes his draft into a Claude Project set up for the tool, and Claude analyzes the text using a skill. In this tool, the skill captures the legal team's historical guidance and its review framework, so the draft is measured against what Anthropic's lawyers have advised before.

The check comes first and does not replace the lawyers. After running it, the marketer still sends the post to Legal, which performs the final review.